**When a plugin disconnects I delete its tools from the array, which seems like the obvious cleanup. Is that wrong now?**

On Claude API models with preserved thinking, such as Claude Fable 5.2, it is. Replayed `thinking` blocks are checked against the set of `tools` they were produced with, so a tool whose provider has gone away should stay in the array.

Withdraw it by announcement. Append a `role: "system"` message containing a `tool_removal` block, which needs the beta `mid-conversation-tool-changes-2026-07-01`, and keep the definition in `tools` unchanged. Your harness should still handle a call to the withdrawn tool: if the model makes one, return an ordinary "not available" error, as you would for any tool that can't run.